# Questions developers ask when leaving a legacy workspace key on Claude Platform

A workspace key is the legacy Developer API key that acts as no one and works in the workspace where it was created. These questions come up when moving off one.

**My scripts run on my laptop. What replaces the workspace key?**
Use CLI sign-in. It is the replacement for code that you run on your own computer.

**Our production workload has an identity provider. Should it get a new key?**
Move it to Workload Identity Federation, which works without a long-lived key.

**We need a service account for a shared workload, and none exists. Who makes it?**
An organization admin does, on the Service accounts page of the Claude Console at `platform.claude.com/keys/service-accounts`. The admin also adds the new account to the workspace.

**Who creates the service account key?**
Ask an organization admin. A service account key acts as the service account and stops working when that account is archived.

**Can an admin script handle key management?**
Organization admins can automate it through Admin API endpoints such as List API Keys and Retrieve API Key.

**Can Retrieve API Key return a key's full secret so that we can deploy it?**
No. The Admin API's key endpoints give back a partly hidden hint of the secret, and the full value is never returned. To obtain a key, create one on the API keys page in the Claude Console (`platform.claude.com/keys/api-keys`).